**Q: As I understand it, the S&P Global tear-sheet skill only writes "Undisclosed" for a deal when there really is no value, and it shows forward multiples alongside trailing ones. Do I have that right?**

Both points are right. Under Data Integrity Rule 7 of the tear-sheet skill (S&P Global plugin, anthropics/financial-services), a deal value returned by the M&A tools must appear in the output, and "Undisclosed" is used only when the tools genuinely return no value. Rule 9 says that if the tools return both trailing and forward (NTM, next twelve months) valuation multiples, both must appear. The skill's reason is that forward multiples are the primary valuation reference for equity research, IB/M&A and corp dev audiences.